**Both tunnel tokens were in the same values file, and that file got shared around. How bad?** Claude Enterprise MCP tunnel on Helm. Our private keys weren't in it.

Treat it as a compromise of the tunnel. A connect token plus a setup token is enough without your keys, because the attacker can add their own certificate authority (CA) to the tunnel. They can then run a proxy that Anthropic trusts and read your requests, including OAuth tokens, and the TLS session doesn't stop that impersonation. Follow the response for a compromise, which applies when both tokens could be exposed. On any install, Helm or Docker Compose, revoke the setup token once setup is finished.